`null` in the `settings` of a stored-values read from the Claude Tag API (beta, Claude Enterprise organizations only) has a narrow meaning: the channel or workspace doesn't store that setting itself. It says nothing about the value in effect, which can come from a broader level or a built-in default. A stored-values read is what a `GET` request returns when `include_inherited` is `false`, its default. Once `include_inherited=true` is sent, `enabled` (whether Claude is on) and `guest_policy` (what Claude does while a Slack guest is in the channel) are never `null`.